The workspace for a bike-share operator's maintenance agent now exists, created by one Terraform configuration. A second configuration defines the Claude Managed Agents resources, and the developer needs a way for it to sign in to that new workspace. The Anthropic Terraform provider (beta, so expect breaking changes) can get this credential in two ways.

At a terminal, log in under a new profile tied to the workspace:

```bash
ant auth login --profile <new name> --workspace-id <id>
```

For a pipeline, the first configuration can create a Workload Identity Federation rule (`anthropic_federation_rule`) for that workspace. This route has an extra step: the first configuration must also add the rule's service account to the workspace with `anthropic_workspace_service_account`.

Whichever is chosen, the second configuration sets `workspace_id` in its provider block, so the provider stops if the credential acts in a different workspace.